**Q: How can I slice my client list with the Dext connector for Claude?**

The portfolio features of the Dext connector handle this. Dext is a bookkeeping automation platform, and its read-only connector on the Claude marketplace can list a firm's clients and filter them in five ways: by accounting integration, by product, by managed status, by health score or by next deadline. The same group of features shows who manages what and who has access. A partner could therefore ask Claude to filter clients by next deadline and then ask who manages each of them.